Sending only the new repository name would wipe the other entries from that list of a Claude Tag Bundle. To extend the write access list from `["acme-labs/*", "acme/api"]` with `acme/web`, include all three entries. The read-only list is not sent, so it stays unchanged. In Python, the method is `repositories.update` in the Claude Tag API, a beta for Claude Enterprise organizations only:

```python
client = anthropic.Anthropic()

result = client.beta.organization.claude_tag.bundles.repositories.update(
    "capp_011CZkZjLP1cWxj5EtMmdgbq",
    repositories=["acme-labs/*", "acme/api", "acme/web"],
)

for repository in result.repositories:
    print(repository)
```